**Memo to a new teammate: why our weather bot calls the Claude API twice**

Welcome aboard. In our logs, each weather question produces two calls to `client.messages.create` in the Python SDK, and that is intended.

The bot relies on tool use, which you may know as function calling. It lets Claude call functions that we define or that Anthropic provides, and through those functions Claude reaches outside APIs. Our `get_weather` function is a client tool, meaning that its code runs in our application. Claude can ask for a lookup, but we have to perform it.

Request one defines the tool and carries the question. The reply contains a `tool_use` block that names the tool and its arguments. We then run the lookup. Request two hands the output over in a `tool_result` block, and Claude writes the answer from it.

In the code below, `messages`, `tools` and `response` come from request one:

```python
tool_use = next(block for block in response.content if block.type == "tool_use")
weather = "15 degrees Celsius, partly cloudy"  # output of our lookup
messages += [
    {"role": "assistant", "content": response.content},
    {
        "role": "user",
        "content": [
            {"type": "tool_result", "tool_use_id": tool_use.id, "content": weather}
        ],
    },
]
followup = client.messages.create(
    model="claude-opus-5-6",
    max_tokens=1024,
    tools=tools,
    tool_choice={"type": "auto", "disable_parallel_tool_use": True},
    messages=messages,
)
print(next(block for block in followup.content if block.type == "text").text)
```

Notice that `+=` leaves the user's original question in place, followed by Claude's reply under the `assistant` role. The result travels in a `user` message even though no person typed it. Its `tool_use_id` repeats the `id` of the call that it answers, and its `content` here is a plain string. We pass the same `tools` and the same `tool_choice` that request one used.